# Questions and Answers on Writing a Thesis Pillar Assessment

These questions concern the Thesis Impact Assessment on pages 6-7 of the earnings update report, as laid out by the earnings-analysis skill in the earnings-reviewer plugin of Anthropic's financial-services repository.

**What does one pillar entry look like?**
The template restates the original thesis statement and assigns a status:

```
■ **Thesis Pillar 1: [Original thesis statement]**

Status: [STRENGTHENED / UNCHANGED / WEAKENED]
```

The text that follows says whether the quarter's results supported or challenged the pillar, names the specific evidence, and explains the impact in 150-200 words. Every key pillar gets the same treatment, and the whole assessment runs one to two pages.

**How should the sentences be written?**
The report's style rules put figures first, so "Revenue grew 15% to $1.2B" replaces "Strong revenue growth". They also call for "vs." in place of "versus", for direct and concise wording, and for a focus on what is new.

**How is evidence cited?**
The skill's sample citations use numbered footnotes with hyperlinked document names, and the documents depend on the type of claim. A beat or miss cites the consensus provider with its as-of date and the dated earnings release. For a guidance change, the footnote identifies the earnings call by date and speaker's remarks, plus the earlier call where the prior guidance was given. A key metric points to a page of the 10-Q filing and a slide of the investor presentation; the template's own sample cites page 23 of a Q3 2024 10-Q and slide 8 of the presentation.